**Q: We're a Node team building a dispatcher for Claude Managed Agents self-hosted sandboxes. I want a class that hands me queue items so I can launch containers myself. What do I import?**

Import `WorkPoller` from `@anthropic-ai/sdk/helpers/beta/environments`. It is the TypeScript SDK's mid-level work poller, and its constructor takes one options object with camelCase keys:

```typescript
import { WorkPoller } from "@anthropic-ai/sdk/helpers/beta/environments";

const poller = new WorkPoller({
  client,
  environmentId,
  environmentKey,
  autoStop: false,
});
```

`client` is your SDK client, `environmentId` is the `env_...` ID of the self-hosted environment, and `environmentKey` is the key generated on the environment's Console page. `autoStop` controls whether a stop signal is posted after the iterator exits, so turn it off when the container you launch owns the stop call. Start a fresh container for each yielded item of type `session`, and keep the environment key out of those containers.